**Enabling server-evaluated tool calls from TypeScript, Ruby or Python**

Developers using the TypeScript, Ruby or Python SDK with Claude Managed Agents request server evaluation of tool calls by passing the JSON shape directly as an object literal, hash or dict. If an older TypeScript or Python release flags the value during type checking, the gap is in that release's types; the wire API takes the value either way. The value selects the `auto` permission policy, shown here in TypeScript:

```typescript
const bashConfig = { name: "bash", permission_policy: { type: "auto" } };
```